**Q: Workers are cheap, so more workers with smaller tasks should always mean a lower bill, right? I'm using a multiagent team in Claude Managed Agents.**

Not always. Delegation has a floor cost, because every worker thread pays a fixed setup overhead regardless of how small its task is. While building the Claude Cookbook orchestrator-pattern notebook, the authors split the same work into more, narrower briefs (a brief is the task the orchestrator sends to a worker), and their bill went up instead of down. Brief granularity has an optimum, so finer slicing stops helping at some point. To see what each delegation costs in your team, read the `usage.list_cost` that each worker thread reports.